**Recovering from a rejected sign-in code in Claude Science**

A code pasted into the old Claude Science desktop app can be turned down, and the wording tells you how far back to go. If the app didn't recognize the code, or says it belongs to an earlier sign-in attempt, get a new one: choose **Open on web** once more, approve access in the browser, and paste the new code in full. Choosing **Back** and repeating the sign-in steps is the remedy for the other message, `PKCE state missing or expired`.